# Three questions from a team that doesn't use Zod

A developer on the team wants structured outputs, the Claude API feature that makes a response follow a JSON schema sent with the request. The project uses the Claude TypeScript SDK and has no Zod dependency.

**Do we have to install Zod to call `parse()`?**

No. Wrap the plain JSON schema in `jsonSchemaOutputFormat()`, which comes from `@anthropic-ai/sdk/helpers/json-schema`, and give the result to `client.messages.parse()` as `output_config.format`. The API's reply conforms to that schema.

```typescript
import { jsonSchemaOutputFormat } from "@anthropic-ai/sdk/helpers/json-schema";

const client = new Anthropic();

const response = await client.messages.parse({
  model: "claude-opus-5-6",
  max_tokens: 1024,
  messages: [{ role: "user", content: "Tag this review: The charger broke in a week." }],
  output_config: {
    format: jsonSchemaOutputFormat({
      type: "object",
      properties: {
        product: { type: "string" },
        is_complaint: { type: "boolean" }
      },
      required: ["product", "is_complaint"],
      additionalProperties: false
    } as const)
  }
});
```

**Will the editor know the shape of the result?**

That depends on how the schema is declared. With `as const`, as above, TypeScript works out the type of `response.parsed_output` from the schema itself, here `{ product: string; is_complaint: boolean } | null`. A schema that you import from elsewhere or generate in code gets no such inference, and `parsed_output` is `unknown`.

**Is the schema we write the schema that gets sent?**

By default it is transformed first, in the same way that `zodOutputFormat()`, the SDK's Zod helper, transforms its schemas. To skip that step, supply a second argument: `jsonSchemaOutputFormat(schema, { transform: false })`. The schema then goes out untouched, so check it yourself: every object needs `additionalProperties: false`, unsupported features return a 400 error, and keywords that aren't part of JSON Schema, such as OpenAPI's `nullable`, should be removed.